**Q: Eulerian data-mining exports in Claude. Which ones, and which tools?**

A: Through the Eulerian Marketing Platform MCP, which connects Claude to a Eulerian Technologies account, Claude can explore data-mining exports for sales, shopping carts, outbound clicks and search engine data. The integration's Claude marketplace listing includes these matching tools:

- `mcp_analytics_datamining_sales`
- `mcp_analytics_datamining_shopping_carts`
- `mcp_analytics_datamining_outbound_clicks`
- `mcp_analytics_datamining_internal_searchengine_request`

All four names share the prefix `mcp_analytics_datamining_`. Other listed tools with that prefix are `mcp_analytics_datamining_estimates`, `mcp_analytics_datamining_goals` and `mcp_analytics_datamining_third_party_sales`. Data-mining exports belong to the integration's Analytics & Reporting area, alongside real-time and batch queries.